**A Claude Code retention arrangement doesn't extend to Claude Science**

Anthropic keeps the requests that the Claude Science desktop app sends to Claude as model-call logs, even when the organization has arranged for no retention of its Claude Code sessions. Such an arrangement stops at Claude Code. The option in question, zero data retention, isn't offered for the Claude Science desktop app. Standalone access to that app ended December 16, 2026, or January 8, 2027 for Enterprise organizations.